`GET /v1/compliance/transparency_log/keys` returns signing keys for the Access Transparency transparency log (beta), but its response does not settle whether a key is legitimate. A key missing from Anthropic's published key fingerprints table is not legitimate, regardless of what the endpoint says. When a checkpoint, the log's signed commitment to its entries, fails the signature check, treat it as a verification failure and report it to your Anthropic account representative or Anthropic support.